Background work in a Claude async tool loop needs a way to quit early when the loop stops a call. The Python stand-in `run_tests` in Anthropic's async tool loop tutorial simulates a slow test run by calling `stop.wait(timeout=10)`, so its 10-second sleep can be interrupted. A stop signal makes it raise `RuntimeError("The test run was stopped.")`; with no signal it returns a fixed test summary. The signal is `stop`, a shared `threading.Event` created with `stop = threading.Event()`.